You do not need to tell Claude's latest models when to hand work to specialized helper agents, because they spot suitable tasks and delegate unprompted. The developer's part lies in the tool definitions: supply tools for launching those helpers and describe them well. From there, Claude can be left to choose when to delegate, though excessive delegation is something to monitor. Anthropic's prompting guidance, which covers Claude 4.6 and later models and Claude Haiku 4.5, calls this native capability subagent orchestration.